**Agent SDK error names and their problem areas**

`CLINotFoundError`, `CLIConnectionError`, `ProcessError` and `CLIJSONDecodeError` are errors that the Claude Agent SDK can report while it works with the Claude Code CLI. Two message texts, `Claude Code process exited with code N` and `Claude Code returned an error result`, sit in the same group, as does a `structured_output` value that comes back as `None`. Together these seven symptoms fall into four problem areas: CLI startup, CLI process exit, large tool calls and results, and structured outputs. A developer who sees any of them should look for the cause in those four areas.